**Per-signal endpoint and protocol variables in Claude Code**

`OTEL_EXPORTER_OTLP_METRICS_ENDPOINT` is an example of a per-signal variable in Claude Code's OpenTelemetry configuration. When a per-signal endpoint or protocol variable is set, Claude Code uses it instead of the generic variable for that signal.

```bash
export OTEL_EXPORTER_OTLP_ENDPOINT=http://localhost:4317
export OTEL_EXPORTER_OTLP_METRICS_ENDPOINT=http://localhost:4318/v1/metrics
```

Here metrics use the second address, and the generic one remains for signals with no override. On machines with managed settings, Claude Code v2.1.217 or later may remove a developer-set per-signal variable at startup if it conflicts with an administrator's value.